A sports club's booking service reads a member ID from a request header that is filled from the agent session's metadata, then shows that member's reservations. Meanwhile, a dozen outside contractors have accounts that let them build on the agent server. The combination becomes risky on self-hosted Claude Managed Agents 0.20.0.

In that release, a caller with the `developer` role became able to set session metadata. If a service trusts that metadata, whether it arrives in headers or in agent tokens, a `developer` can pose as someone else, such as another club member.

Before upgrading, the club should review who holds the role and keep `developer` only for people it trusts. The concern applies to deployments that have such a service relying on session metadata.